If `/install-github-app` doesn't appear in a Claude Code session, two explanations are worth checking. Sessions that run through Microsoft Foundry, Google Cloud's Agent Platform, or Amazon Bedrock hide the command without any configuration. Elsewhere, someone may have hidden it on purpose with the environment variable `DISABLE_INSTALL_GITHUB_APP_COMMAND`, which does so at the value `1`. In a `settings.json` file, that choice would look like this:

```json
{
  "env": {
    "DISABLE_INSTALL_GITHUB_APP_COMMAND": "1"
  }
}
```